**Q: I keep seeing system messages in two different Claude API features. Are they the same thing described twice?**

No, they are two separate features that both rely on system messages. The first is mid-conversation system messages: you append a system message to a conversation that is already under way, which works on the models that accept it. Its page is `https://platform.claude.com/docs/en/build-with-claude/mid-conversation-system-messages.md`. The second is per-message effort, whose request combines a system message with a beta header. Its page is `https://platform.claude.com/docs/en/build-with-claude/effort-per-message.md`. Each page lists its own model support, and the per-message effort page also lists platforms, so check the page for the feature you plan to use rather than assuming that support for one carries over to the other.